**In our admin tool someone can open an agent's config, go to lunch, and hit save an hour later. How do I make Claude Managed Agents refuse that save if the agent changed in the meantime?**

Send a `version` with the save. UpdateAgent (`POST /v1/agents/{agent_id}`) accepts `version`, a number that is 1 or higher, and uses it for optimistic concurrency: the update is checked against the version you name, and a mismatch comes back as HTTP 409. Submit the version that the form was based on, and treat a 409 as a sign that the form is stale.

The guard exists only when the field is present. An update with no `version` is unconditional, and the last write wins. Managed Agents is in beta (`anthropic-beta: managed-agents-2026-04-01`).